# Onboarding briefing: the tool handlers you now maintain

Welcome to the team. Our office assistant calls the Claude API, and three of its tools are Anthropic-schema client tools. The name has two halves. "Anthropic-schema" means that Anthropic publishes the tool's schema and trains Claude on it. "Client" means that Anthropic executes nothing: when Claude returns a `tool_use` block, our application carries out the call and responds with a `tool_result` block. Five tools work this way: memory, bash, text editor, computer use and browser use.

| Handler you own | What Claude does with the tool |
| :-- | :-- |
| Memory | Stores information and retrieves it across conversations, in files that we control |
| Text editor | Views and modifies text files to debug, fix and improve code |
| Computer use | Takes screenshots and controls the mouse and keyboard in a desktop environment |

**Telling the two file tools apart.** Memory is for carrying something from one conversation to a later one, such as a user's preferred report layout. The text editor is for working on a file itself, such as repairing a broken spreadsheet export script. Each read and write passes through our code in both cases.

**When the desktop doesn't move.** Claude only requests a click or a screenshot. If nothing happens on screen, start by checking that our computer use handler performed the action and returned its result.

**The team next door.** Their prototype runs on Claude Managed Agents, which supplies a built-in toolset that Claude uses autonomously within a session. Custom tools are added there in a way specific to Managed Agents.